**The Plugins API in a CI release pipeline**

The Plugins API for Claude Enterprise lets a CI pipeline upload every tagged plugin build and determine when each one is served. The Enterprise Admin API key needs both `read:plugins` and `write:plugins`. The plugin must be organization-owned and sit in a `manual` marketplace, because marketplaces synchronized from Git accept no uploads. This request lists the candidate marketplaces:

```
GET /v1/organizations/plugin_marketplaces?owner_type=organization&source=manual
```